# Questions and Answers: Implementation Status of the MCP Skills Extension

These answers concern SEP-2640, the Model Context Protocol (MCP) proposal for serving Agent Skills (directories of agent instructions centered on `SKILL.md`) as MCP resources. It was created on 2026-04-23 and is Final, which means it records the design as accepted and omits later protocol changes.

**Why does the proposal list reference implementations at all?**
Its type is Extensions Track. SEP-2133 says that a proposal of this type cannot go to review without a reference implementation in at least one official SDK.

**Which host applications prototyped it?**
Four are named: codex, fast-agent, gemini-cli and Claude Code. A prototype host reads `skill://` resources and surfaces the resulting skills alongside filesystem skills.

**Was the Claude Code prototype available publicly?**
Not according to the SEP, which described it as an internal prototype at Anthropic that was not yet public. The other three hosts have linked pull requests.

**Is there an example on the server side?**
The prototype server implementation is the GitHub MCP Server, through pull request github/github-mcp-server#3046.

**Must an implementation handle tar or ZIP archives of a skill?**
Archives are not part of the extension. If they are ever reconsidered, two questions come first. One is how to limit unpacking risk on the host, perhaps through a profile that forbids symlinks and non-regular entries and declares the uncompressed size. The other is how to keep an archive an optimization that is never a skill's only retrieval path. Its unpacked contents would also have to equal the file set that the skill entry enumerates in `resources`.